Finding outdoor routes and finding highlights near a location are the two jobs Claude can do with komoot's data, and there are two tools named accordingly. One is `find_routes_by_location` and the other is `find_highlights_by_location`. Together they make up the tool list of the komoot connector, the Claude marketplace listing tagged "Discover outdoor routes and highlights".